# Forum thread: "My extra message replaced the whole conversation"

**Question.** I'm on the Anthropic PHP SDK and tried to append a turn through `extraBodyParams`. The first message is gone from the request. Is this a bug?

```php
use Anthropic\RequestOptions;

$message = $client->messages->create(
    maxTokens: 1024,
    messages: [['role' => 'user', 'content' => 'Hello, Claude']],
    model: 'claude-opus-5-6',
    requestOptions: RequestOptions::with(
        extraBodyParams: ['messages' => [['role' => 'user', 'content' => 'One more thing']]],
    ),
);
```

**Accepted answer.** This is how the option works. `messages` is a documented parameter, and an `extraBodyParams` key that matches one replaces it completely, nested values and all. Nothing is merged. Put both turns in the normal `messages` argument. Also watch the spelling of extra keys: they follow the API, so you would write `max_tokens`, not the PHP argument name `maxTokens`.

**Follow-up from the asker.** Any similar traps with the other two options?

**Reply.** Two rules. A query parameter goes either in its documented argument or in `extraQueryParams`, never in both. For betas, call a beta method and use its `betas` parameter instead of adding an `anthropic-beta` header.

**Follow-up.** And if the endpoint I want has no SDK method because it's undocumented?

**Reply.** The `extra*` options add parameters to a request. To reach an undocumented endpoint, use the client's `request` method, which still gives you authentication and retries:

```php
$response = $client->request(
    method: 'post',
    path: '/undocumented/endpoint',
    query: ['dog' => 'woof'],
    headers: ['useful-header' => 'interesting-value'],
    body: ['hello' => 'world']
);
```